**What's an `svac_` ID, and which role should I give one that I create by API?**

On Claude Platform, `svac_...` marks a service account in Workload Identity Federation (WIF). It is a non-human identity: when a workload such as a CI job holds a federated token, the token acts as this account rather than as a person.

For accounts created through the Admin API, pass `developer` as `organization_role`. In Python:

```python
client = anthropic.Anthropic()

account = client.organization.service_accounts.create(
    name="batch-runner", organization_role="developer"
)
```

The call itself must be authenticated with an `org:admin` OAuth token, and an Admin API key is refused. Before federated tokens can act in a workspace other than the organization's default one, the account also needs a membership there.